**How the migration Job gets its name**

The migration Job of self-hosted Claude Managed Agents, which runs the database schema change on Kubernetes, takes the server Deployment's name followed by `-migrate`. Look up the Deployment name by its label:

```bash
server=$(kubectl -n cma-server get deployment -l anthropic.com/role=server -o jsonpath='{.items[*].metadata.name}')
echo "$server"
```

In that terminal, `$server-migrate` now refers to the Job. Should `echo` print nothing, confirm that `kubectl` is pointed at the right cluster.